**Counting EFS changes from webhook traffic**

A platform that counts one Enterprise Frontier Safeguards (EFS) change per webhook delivery may overcount. A single change can be reported more than once, under a different top-level `id` each time. In other cases the platform retrieves the Claude Platform user profile after an event and finds `programs.efs` looking the same as before. Both behaviors are possible with the `user_profile.program_status_updated` event, which says only that a status might have changed.